**Pull request description: remind our Haiku executor, but spare the easy tickets**

*Summary.* Our ticket-fixing agent (Python SDK, Messages API) runs a Haiku executor with the advisor tool, a beta feature enabled by `advisor-tool-2026-03-01` that lets the executor consult a higher-intelligence advisor model. Logs show that it rarely asks. This change adds the mid-conversation nudge, a prompting pattern that lives entirely in our loop. In its standard form, a short reminder goes out as an extra user message before the second assistant turn if the first turn had no advisor call.

*Why we deviate from the default.* The reminder raises the advisor call rate, and that can send trivially simple tasks into a consult they do not need. Our queue mixes one-line fixes with real design work, so two mitigations are included:

1. `NUDGE_TURN`, the assistant turn that the reminder precedes, is 3 instead of 2, so two-turn tasks complete first.
2. The reminder is gated on `is_complex`, a complexity flag that our triage code already computes.

```python
NUDGE_TURN = 3

results = run_your_tools(response.content)  # tool_result blocks
if results:
    messages.append({"role": "user", "content": results})
if turn == NUDGE_TURN - 1 and not advisor_called and is_complex:
    messages.append({"role": "user", "content": NUDGE_TEXT})
```

*Note for reviewers.* The two consecutive user messages are intentional and valid. Tool results come first and the reminder follows in a message of its own, which keeps it distinct from tool output. In Anthropic's testing on Claude Haiku 4.5 and Sonnet executors, this shape behaved the same as a sibling block inside the results message.

*Follow-up.* Should the executor turn out to call the advisor reliably by itself, typically from some turn N, `NUDGE_TURN` must move above N.